Auditing and rewriting a bloated CLAUDE.md or AGENTS.md file, including a local or user-level variant of either, is the job of a single skill packaged in a Claude marketplace plugin. Writing a new agent-instruction file from scratch is the skill's other listed use. It is named `agents-md-optimizer`, and it is the only item that the MSApps Agents MD Optimizer plugin shows under "What's included".